Half the work is done at a city parks department: the identity provider now advertises a tunnel address, yet the permit-bookings MCP server still tells clients to look for sign-in at the old internal host. Split metadata, the method that sends Claude Enterprise's OAuth calls through an MCP tunnel by editing discovery documents, requires changing the MCP server's document as well.

That document is `/.well-known/oauth-protected-resource`. Its `authorization_servers` entry must point at the tunnel hostname of the authorization server's route, spelled exactly as the new `issuer`:

```json
{
  "resource": "https://docs.abc123.tunnel.anthropic.com/mcp",
  "authorization_servers": ["https://auth.abc123.tunnel.anthropic.com"]
}
```

If the new `issuer` includes a path, such as `/realms/example`, the entry includes it too. Clients on the department's own network that read these documents get tunnel hostnames after the edit and can't sign in.